**Update first, then look at concurrency**

Before any Claude Managed Agents (beta) session is created with async tools, check what serves its tool calls. If that is `EnvironmentWorker` or the session tool runner, move to the latest version first. The question of how many calls run simultaneously is tied to an option on both: TypeScript names it `maxConcurrentCalls`, Go names it `MaxConcurrentCalls`, and the base name is `max_concurrent_calls`.